**I've used a few docs tools with coding agents. Am I right that Context7's `query-docs` searches across every library at once and returns whatever it finds, unsorted?**

No, on both counts. In the Context7 plugin for Claude Code, which Upstash maintains, `query-docs` fetches documentation for one specific library, and it ranks that documentation by relevance to the question you asked. If you ask about the Prisma syntax for relations, for example, the tool retrieves Prisma documentation ranked against that question. Searching for libraries belongs to a separate tool, `resolve-library-id`, which returns Context7-compatible identifiers such as `/vercel/next.js` and the available versions.